**Using instructions written for AI coding agents with Claude Code**

A repository may already have project instructions addressed to AI coding agents and no `CLAUDE.md`. Claude Code is able to load such an instruction file as a substitute for `CLAUDE.md`. Possible locations include the project root and the `.claude/` directory, and any other directory works as well. The file Claude Code can load this way is named `AGENTS.md`.